Suppose an MCP (Model Context Protocol) server written with the Python MCP SDK has a `read_doc_contents` tool, and you want to confirm that it returns the right text. Pick that tool in the list, enter a document ID such as `deposition.md` in the `doc_id` field, and run it. Then look for a success result and compare the output with what you expected. All of this takes place in the MCP Inspector, where the run button reads "Execute Tool" (version 1 called it "Run Tool").